For an electronics repair guide, a developer photographs whole circuit boards and asks Claude to point at tiny test pads. Large chips are located well, while the pad positions are loose.

Small elements lose coordinate precision when Claude downscales an image to fit the model's resolution limits. The Claude API leaves two options for fine targets.

One is cropping. Cut out the region of interest, send only that crop, and offset what comes back by the crop origin, meaning the crop's top-left corner in the full photo. In Python, for a crop that fits the limits without a resize:

```python
x_full = x + crop_left
y_full = y + crop_top
```

The other is a high-resolution-tier model, which allows 2,576 px per edge and 4,784 visual tokens, compared with 1,568 px and 1,568 tokens on the standard tier.